The Meeting SDK iOS Guide is a reference file in the partner-built Zoom plugin, a Claude plugin for planning, building and debugging Zoom integrations that is kept in the GitHub repository anthropics/knowledge-work-plugins. Its scope is integration of Zoom's Meeting SDK on iOS. Four areas fall within that scope: initializing and authenticating the SDK, the default UI and the custom UI, joining and starting meetings, and features used during a meeting. The file sits at `partner-built/zoom-plugin/skills/meeting-sdk/ios/ios.md`.